**Q: Beyond values, did MagicSchool test whether Claude gave better output?**

It did. MagicSchool, the K-12 AI copilot, ran its own A/B testing, meaning comparisons of alternative versions. According to Anthropic's case study, it found that Claude consistently produced more challenging and creative worksheets, along with more reliable answer keys. Founder Adeel Khan put it this way: "Claude stood out for its accuracy, speed, and ability to understand complex educational concepts." These results are MagicSchool's own findings, and the case study does not name the Claude model version that was tested.